At an apparel label, the person who chases knockoffs wants to describe which names he keeps an eye on and how often. Part 6, Brand protection, of the ip-legal plugin's cold-start interview (Anthropic's claude-for-legal repository) collects that. It is optional and trademark-only, so Claude skips it for a user who does not practice trademark.

For him, it asks four things. Watched marks are the specific marks actively monitored for third-party use, listed by name or answered with "none — reactive only." Watch jurisdictions are US, EU, UK, or global via a watch service. The watch service is Corsearch, CompuMark, internal review of new TM (trademark) filings, or none. Monitoring cadence is weekly, monthly, quarterly, or on-demand. The answers are recorded under `## Brand protection` in the practice profile that the interview writes.